**Q: Is there a way in Anthropic's Java SDK to narrow the workspace list by user profile, rather than fetching everything and filtering it myself?**

There is, starting with version 3.18.0 of the Anthropic Java SDK, released on 2026-12-07. It added a `user_profile_ids` filter to the call that lists workspaces.

That release included a second workspace change, the `storage_capacity_reached` error code on workspaces, which your error handling may need to recognize. Outside workspaces, 3.18.0 also added `plugin_id` to organization skills analytics. If any of these three names is missing from your SDK, check whether you are on a version earlier than 3.18.0.